An admin at a pottery-class marketplace has picked the GitHub Actions workflow in the infrastructure repository to run access setup for all other jobs. He has the Claude Console open and needs to know where to click.

He is creating a Workload Identity Federation (WIF) rule on Claude Platform, the Console-made rule that lets a workload obtain an `org:admin` token for the Admin API. On the Workload identity page at `platform.claude.com/keys/workload-identity`, he selects **Connect workload** and creates one federation rule for that workflow. Under **Advanced rule options**, he sets the OAuth scope to `org:admin`. The wizard then creates a new service account with the Admin organization role, or asks him to pick an existing admin service account as the target.

The rule should match one exact workload identity and never a broad pattern. For GitHub Actions, he pins `subject_prefix` to a protected branch, such as `repo:my-org/my-repo:ref:refs/heads/main`.